**Q: How do I locate the cgroup directory for a Claude Code self-hosted runner? I need it to read the process counters.**

Work from the host rather than inside the container. Get the runner's process ID, with `ps` for example, then read `/proc/<pid>/cgroup` for that ID. What you see tells you the cgroup version and the path:

- If a line contains `:pids:`, the host is on cgroup v1. Append the text after `:pids:` to `/sys/fs/cgroup/pids`.
- If there is just one line and it begins with `0::`, the host is on cgroup v2. Append the text after `0::` to `/sys/fs/cgroup`.

On Kubernetes, the host means the node. This applies to runners in self-hosted environments, in public beta on Team and Enterprise plans.